A backend developer writing a small in-house gateway captured a day of Claude Code traffic and turned it into a fixed schema: these headers, these body fields, nothing else. He plans to call the design finished.

That snapshot will go stale. An LLM gateway for Claude Code should regard request headers and body fields as open lists, meaning sets that can grow. Claude Code picks up capabilities from release to release, and they reach the gateway in three forms: new values in the `anthropic-beta` header, new fields in the request body, and now and then new headers named `anthropic-*` or `x-claude-code-*`.

He should drop the closed schema. Toward an Anthropic-format upstream, the gateway passes `anthropic-*` headers and body fields through unchanged. If the upstream is non-Anthropic, such as Amazon Bedrock or Google Cloud's Agent Platform, the gateway has to bridge the schema difference.